**Troubleshooting steps in the Zoom plugin's Windows Meeting SDK authentication guide**

The Windows Meeting SDK authentication guide in the partner-built Zoom plugin for Claude sets out four troubleshooting steps for authentication problems, in this order:

1. Check the JWT (JSON Web Token) that the app uses to authenticate.
2. Verify the value returned by `SDKAuth`, the call that submits the token.
3. Confirm that `onAuthenticationReturn`, the callback that reports the authentication result, actually fires.
4. Test the network.

The guide belongs to the Zoom plugin in Anthropic's knowledge-work-plugins repository.